**Keeping a parent-level project report running**

Say organizations A, B and C are read by a parent organization's key, and C has no access to project tags. The parent's beta request by project to the Usage and Cost Analytics API then fails with `400`. Naming A and B in the request fixes it, while the remaining rules for parent organizations stay in force. The list goes in `organization_ids`. Mind the capitalization: Go uses `OrganizationIDs`, C# `OrganizationIds`, PHP `organizationIDs` and Java `organizationIds`, and curl adds brackets as `organization_ids[]`.